A shell alias at a furniture-design studio appends `--profile cma-server` to every `ant` CLI command, as a home-made way of keeping traffic on the studio's self-hosted Claude Managed Agents server. A developer has been starting workers through that alias all week.

The alias has no effect on workers. `ant beta:worker` commands ignore `--profile`, so the `cma-server` profile written at login doesn't steer them. They reach the self-hosted server when `ANTHROPIC_BASE_URL` points at it:

```bash
export ANTHROPIC_BASE_URL=https://cma.example.com
```

The URL is the one given to `cma-server-admin login`, and each new terminal needs the export again. Claude Code and `docker compose` stay out of that terminal, since they read the variable too.

The past week also needs attention. With the variable unset, a request can go to `api.anthropic.com` along with the keys in it. If the developer's worker sent its environment key there, that key must be replaced.